A zero-byte file and a Unicode traceback are all that remain of the phrase list in a travel phrasebook app. The Python backend had been applying one of Claude's corrections, reopened the file with `open(file_path, "w", encoding="utf-8")`, and failed on an invalid character during the write.

This is a pitfall of implementing the `str_replace` command for Claude's text editor tool (`str_replace_based_edit_tool`), where the developer's own code saves the edited text. An error on invalid Unicode at the write step would leave the file empty. Adding `errors="replace"` to the `open` call prevents that, because Python then writes `?` for the invalid Unicode instead of raising an error:

```python
new_content = content.replace(old_text, new_text)
with open(file_path, "w", encoding="utf-8", errors="replace") as f:
    f.write(new_content)
```

After the same input, the phrase list would keep its contents and show a `?` where the invalid character stood.